`agent` and `archived_at` are two fields of the deployment object that the beta Claude API returns from `POST /v1/deployments` in Managed Agents. The `agent` field is a reference to the agent the deployment runs, made of `type: "agent"`, an `id` and a numeric `version`, and it is resolved to a concrete version. The `archived_at` field holds the time the deployment was archived as a date-time string, and it is null when the deployment is not archived.

```json
"agent": {"type": "agent", "id": "<agent_id>", "version": 3},
"archived_at": null
```